**After `docker compose down --remove-orphans -v` on my self-hosted Claude Managed Agents Compose stack, I assumed everything was gone. Is anything left over?**

Yes: the session volumes. A permanent erase of agents, sessions and their files takes two commands, database first and session volumes second:

```bash
docker compose down --remove-orphans -v
docker volume rm $(docker volume ls -q --filter label=cma-server.project=cma-server)
```

You ran only the first. Before running either one, check whether you chose your own Compose project name. If you did, export that name as `COMPOSE_PROJECT_NAME`, and in the second command swap the `cma-server` that follows `project=` for your name. Skipping those changes can delete the data of a different stack.